**Q: I'm new to command-line tools and a bit nervous. How much work is it to get Claude Code up and running?**

Setting up Claude Code takes two steps.

1. Install Claude Code by following Step 1 of the Claude Code quickstart.
2. Start it and log in by running this command in your terminal:

```
claude
```

The first time you run `claude`, it prompts you to log in to your Anthropic account. After that, Claude is available directly in your terminal and ready to help with your coding project. Claude Code works on macOS, Windows (natively or inside WSL) and Linux, and a full setup guide is available at docs.anthropic.com if you want more detailed instructions.